For work on the desktop that takes several steps, the companion to use is Claude Cowork, and the course that explains it, at no cost, is "Introduction to Claude Cowork". Someone whose goal is to bring Claude into development workflows has a separate course to take. That one is also free and is titled "Claude Code in Action".